**Managed by** is a label that can appear for a billing account on the Seats page of the Claude for government tenant admin portal. It is followed by an organization's name and takes the place of the number fields used to edit seat allocations. It means that the named organization's Primary Owners manage that account's seats.